Relative coordinates are values from 0 to 1, obtained by dividing Claude's pixel coordinates by the dimensions of the resized image that the Claude API processed. They can be multiplied by the width and height of whichever surface the application acts on. That surface may be the original image, a full-resolution scan, or a screen. On HiDPI screens where screenshot pixels differ from logical coordinates, a further division by the display scale factor is needed.